**Worked Example: Routing a Meeting Recorder Idea with the Zoom Plugin**

Suppose a developer has installed the Zoom plugin for Claude, found at `partner-built/zoom-plugin` in the anthropics/knowledge-work-plugins repository on GitHub, and invokes `/start` with this request: "I want to build a recorder for our Zoom meetings." The plugin's `start` skill, a set of instructions for Claude, sets out how such a request should be handled.

**Step 1: Classify the job.** The skill has Claude sort requests by job-to-be-done, not by product name alone. Here the job is building a recorder.

**Step 2: Route.** In the skill's routing table, building a bot, recorder or real-time meeting processor maps to the `build-zoom-bot` skill. The word "meetings" does not change that. The other meeting-related row, `build-zoom-meeting-app`, is for users who want to embed or customize a Zoom meeting flow.

**Step 3: Give a first answer.** The operating rules say, "Keep the first response architectural and actionable, then go deep." The opening reply should cover the shape of the solution and what the developer can act on, with depth coming afterward.

**Step 4: Add references.** Product-specific material enters only after the route is clear. The skill lists eight supporting Zoom references: `general`, `rest-api`, `meeting-sdk`, `video-sdk`, `webhooks`, `websockets`, `oauth` and `zoom-mcp`. They are to be used only once the workflow has been selected, which in this example means after `build-zoom-bot` is chosen. Even then, Claude is told to pull in a deeper reference only when it directly helps the current decision or implementation.